# Mixed audio and per-user audio compared

A bot built from the Zoom plugin's Linux transcription bot guide (partner-built/zoom-plugin in anthropics/knowledge-work-plugins on GitHub) can receive meeting audio in two ways. Both are callbacks overridden in `TranscriptionAudioDelegate`, the C++ class from Step 5 that derives from the Zoom Meeting SDK interface `IZoomSDKAudioRawDataDelegate`.

| | Mixed audio | Per-user audio |
|---|---|---|
| Callback | `onMixedAudioRawDataReceived(AudioRawData* data)` | `onOneWayAudioRawDataReceived(AudioRawData* data, uint32_t node_id)` |
| Content | The meeting's mixed audio | Audio for each user |
| Speaker identifier | None in the signature | `node_id` |
| Use in the example | Forwarded to the transcription client | Optional, for speaker diarization |
| Written to the debug file | Yes, when the file is open | No |

Speaker diarization means attributing speech to individual speakers. The guide names it as the purpose of the per-user callback and leaves that callback's body without working code.

The debug file is an optional aid. The delegate keeps a `std::ofstream` named `debug_file`, opens `meeting_audio.pcm` in binary mode, and writes each mixed-audio buffer to it with `debug_file.write(buffer, buffer_len)`.

Setup and teardown belong to the class as a whole. The constructor connects the transcription client and opens the file, while the destructor disconnects the client and closes the file if it is open:

```cpp
TranscriptionAudioDelegate() {
    transcription_client.connect();
    debug_file.open("meeting_audio.pcm", std::ios::binary);
}

~TranscriptionAudioDelegate() {
    transcription_client.disconnect();
    if (debug_file.is_open()) {
        debug_file.close();
    }
}
```